`foundry` names two paths in the Claude Office add-in's direct cloud setup, both leading to Azure AI Foundry. The first provisions a Foundry resource plus an API key, and its manifest keys are `azure_resource_name` and `azure_api_key`. The second, keyless `foundry`, uses per-user Entra sign-in and needs a Foundry resource and the organization's own Entra app. The `claude-for-msft-365-install` setup wizard gives these manifest keys for the keyless path:

```
azure_resource_name
entra_sso=1
graph_client_id
entra_scope=https://cognitiveservices.azure.com/.default
gateway_auth_source=entra
```